Memos, letters, clauses and motions can be produced in Claude from research, reworked through conversation, and exported as Word or PDF files. This drafting workflow belongs to the Clio plugin, the Claude marketplace integration that brings in Vincent, Clio's legal AI agent. Clio Work is required, and available features depend on the user's plan.